Windsor Organic Traffic is the connector included in the Windsor.ai for Organic Traffic plugin, which is listed in the Claude marketplace. The listing states that it connects to `mcp.windsor.ai`. Its name is slightly shorter than the plugin's own name. It ships alongside the plugin's skills, slash commands and agent, which report on organic search and website traffic through Windsor.ai.